Mariana leads engineering at a logistics company, and her developers lose afternoons chasing red checks and small review comments on open pull requests. She wants Claude to handle that follow-up work, but she isn't sure whether it's a per-developer install or something central.

PR Steward fits this need: once active, it pushes commits that address review feedback and tries to fix failing checks and merge conflicts. Setup happens at two levels. First, someone turns PR Steward on for the Claude organization. Then they turn it on separately for each repository where it should work.

Whoever does the setup needs either an Owner role in the Claude organization or the Claude Ship Admin permission. Mariana holds neither, so she asks a colleague who is an Owner to carry out both levels.